A site reliability engineer, Noor, maintains the program that generates Claude Code policy on each developer machine. She learns it has broken only when someone complains in chat, and she wants an alert.

That program is a policy helper, whose output serves as the managed settings. Claude Code v2.1.274 or later reports its health in `managed_settings.helper.state` on the `claude_code.managed_settings_resolved` OpenTelemetry event, for the helper configured by the selected MDM or file source.

`"ok"` means the helper's output is serving as the managed settings. A failed last run produces one of `"bad_path"`, `"not_a_file"`, `"exit_nonzero"`, `"timed_out"`, `"oversize"`, `"parse_failed"`, `"envelope_invalid"`, or `"schema_rejected"`, so Noor alerts on those eight values.

`"none"` isn't a failed run. It appears when no helper is configured, or when the source configuring it is neither an MDM policy nor a managed settings file.